The `limit` parameter on a Claude Enterprise Plugins API list call determines how large each page of results is. Where the SDK or the `ant` CLI fetches additional pages automatically, it places no ceiling on the total. C# and Go write it as `Limit`, and Java and Rust as `.limit()`. The Python loop below requests pages of 20 and keeps going past the first page when more plugins exist:

```python
client = anthropic.Anthropic()

plugins = client.organization.plugins.list(owner_type="organization", limit=20)

# Automatically fetches more pages as needed.
for plugin in plugins:
    print(f"{plugin.id}: {plugin.name}")
```